**I mentor junior developers and worry Claude Code will stop them from learning. Is that inevitable?**

It depends on how they use it. Used well, Claude Code is an effective explainer. The Claude Code champion kit suggests encouraging junior engineers to have Claude explain a file and its call sites, the places it is called from, before they ask it to change anything. Run this prompt together with one of them, with `@file` replaced by a reference to a real file in your repository:

```
Explain @file and where it is called from
```

The order matters here: the explanation comes first, and the edit request follows.